The Kuliko AI plugin for Claude, a study plugin in the Claude marketplace, provides five tools for quizzes and review, along with one subscription tool:

```
get_quiz_questions
get_quiz_results
get_quiz_status
list_quiz_attempts
get_flashcard_due_counts
get_subscription
```

Four of the names refer to quizzes (questions, results, status and attempts). The fifth refers to counts of flashcards that are due, and the last refers to the subscription.